`null` is not an accepted value for `injection_location`, or for its `header` or `body` field, on a Claude Managed Agents environment-variable vault credential. An explicit `null` returns 400; omit the object or field instead. The object selects where in a request the secret is substituted, and at least one location has to stay enabled, so a create or update that would disable both also returns 400:

```json
{"injection_location": {"header": false, "body": false}}
```

Responses always include both `header` and `body` with their resolved values.